Before a bank's analysts can try a new AI tool, its vendor risk reviewer has to fill in a checklist of administrative and security controls. The analysts want to use several parts of Claude's financial offering, and he wonders whether the controls apply to only some of them.

Anthropic says they apply to the whole thing. In its guide to Claude for the financial industry, Anthropic states that the Claude ecosystem for financial services, meaning its connectors, plugins, partner MCP apps and ten pre-built agent roles, all "runs on the enterprise controls regulated firms require." The controls it names are SSO, SCIM, audit logs, custom data retention, and ISO/IEC 42001:2023 certification. The guide introduces that list with "including," so it names examples and does not present them as the full set. The reviewer can record those five items and take further questions to sales@anthropic.com.